A genealogy site is rewriting its record-lookup worker from Ruby into Go. The old code blanked out the pace setting on the backup model, and the engineer needs the same thing in the new language.

The setting is a `null` value for `speed` on a fallback entry, the item naming a model that retries a refused Claude API request. Each SDK spells it differently:

| SDK | Form |
| --- | --- |
| Ruby | `{model: model, speed: nil}` |
| Go | `ExtraFields: map[string]any{"speed": nil}` |
| Python | `{"model": model, "speed": None}` |
| TypeScript | `{ model, speed: null }` |

Go sends the value through `ExtraFields`. In client-side fallback, `null` removes `speed` from the retry. In server-side fallback, it means standard speed under the `server-side-fallback-2026-07-01` beta, but counts as not set under `server-side-fallback-2026-06-01`.